A data analyst is building a business case and needs to separate what one added model contributed from what a translation platform was already achieving. He wants a before-and-after figure.

The Lokalise case study on claude.com provides one. After adding Claude (the integrated model was Claude 3.5 Sonnet), the localization platform Lokalise saw up to a 5% increase in translations ready to publish without post-editing, that is, without manual correction. The comparison point was Lokalise's baseline using other models.

Two limits belong in his report. The figure is "up to" 5%, so it is the upper end, and it applies to selected language pairs, meaning particular combinations of source and target language. The case study says this improvement translates directly to time and cost savings for Lokalise's customers.